**Worked Example: Investigating a Failing Service with Claude and Railway**

The Railway connector is a Claude marketplace listing that lets Claude deploy, manage and debug apps and infrastructure by working directly in a user's Railway workspaces. This hypothetical example follows a developer whose service has started failing in production.

1. **Finding the service.** The developer asks Claude what is running. Claude can list projects, then services, then deployments. The results are limited to the projects and workspaces that the developer's Railway account can access, since everything the connector does is scoped that way.

2. **Checking the current state.** Next the developer asks how the production environment is doing, and Claude checks its live status.

3. **Reading the logs.** The developer wants evidence, so Claude pulls logs. Build, deploy and HTTP logs are all available through the connector, and the developer can go through them with Claude without leaving the conversation.

4. **Bringing in Railway's agent.** Suppose that the problem turns out to need several steps to resolve. The connector includes railway-agent for complex, multi-step operations. It is a conversational bridge to the infrastructure agent that Railway itself provides, and that agent is able to inspect the service, diagnose the failure and apply a configuration change on the developer's behalf.

5. **Confirming risky steps.** If the fix involves a destructive action, it does not simply go ahead. The connector gates destructive actions behind explicit confirmation, so the developer has to confirm such a step first.